Replacing the token that cloudflared (Cloudflare's tunnel agent) uses in a Docker Compose deployment of MCP Tunnels, currently in private beta, requires a fresh API token that is revoked as soon as the work is done. With that token exported as `API_TOKEN`, run `docker compose run --rm setup` again. Next, set `TUNNEL_TOKEN` again with `export TUNNEL_TOKEN=$(sudo cat tunnel-data/tunnel-token)` and apply it with `docker compose up -d cloudflared`. One edit comes before all of this: in `docker-compose.yaml`, increment the setup service's `--token-version` value.